`Resource: "*"` is the scope of every AWS managed policy for Claude Platform on AWS. It applies equally to `AnthropicFullAccess`, `AnthropicReadOnlyAccess`, `AnthropicInferenceAccess`, `AnthropicLimitedAccess` and `AnthropicSelfHostedEnvironmentAccess`. The five differ in which actions they grant, but none of them holds a principal to one workspace. A single-workspace limit comes from a custom IAM policy that sets `Resource` to the workspace ARN, which has this format:

```text
arn:aws:aws-external-anthropic:{region}:{account-id}:workspace/{workspace-id}
```